**KPMG, Anthropic, and the question of client data**

KPMG ranks among the world's largest professional services firms. As of November 2026 it had more than 276,000 employees, who provide audit, tax, and advisory services across 138 countries and territories. Much of the data that passes through the firm is not its own: it belongs to clients, and those clients often operate in highly regulated industries.

That fact gives its name to "KPMG's Todd Lohr on AI when your data is also your clients' data," an interview that Anthropic published in the Perspectives category on claude.com on November 23, 2026. Lohr is KPMG US Vice Chair and Head of Client Technology & Innovation. His job centers on bringing AI to clients through products and platforms, and he has worked on the firm's AI capabilities for more than a decade. The interview's theme is adopting frontier AI and building safeguards at the same time.

Lohr traced the partnership to shared values. KPMG had watched Anthropic very closely since its founding, he said, and found the company's mission intriguing "because we share a lot of the same values." He called trust foundational at KPMG, both as something clients expect across audit, tax, and advisory and as the thing that underpins confidence in the capital markets.

The same concern shaped his reaction to Enterprise Frontier Safeguards, an Anthropic offering for detecting sophisticated misuse, which KPMG saw early. Data retention stood out to him, meaning that KPMG will be able to keep data inside its organization while still having access to frontier models. He described KPMG as "the trustee of our clients' data in some of the most sensitive, regulated environments," obliged at all times to consider how clients want their data used and what the firm can use it for.